**Where the web tools execute, and who gets a say in what they reach**

Claude Managed Agents (beta header `managed-agents-2026-04-01`) gives an agent a sandbox to work in, but two of its built-in tools operate outside it. `web_search` and `web_fetch` execute on Anthropic's servers. That location explains an otherwise surprising rule: a self-hosted environment does not narrow the sites these tools reach, and neither does `unrestricted` networking.

Control comes from three places instead. The organization has web search and web fetch settings on the **Capabilities** page of the Claude Console. A cloud environment contributes its `allowed_hosts` list, though only when its networking is `limited`. The agent itself can carry an `allowed_domains` or `blocked_domains` list on each web tool, which tightens access further.

The environment's list treats the two tools differently at runtime. Asking `web_fetch` for a URL whose host `allowed_hosts` does not match produces an error result with the code `url_not_allowed`. With `web_search`, results from unmatched hosts are left out of what the agent sees.

Organization settings combine with the agent's lists as an intersection. Where the organization restricts search domains, a result reaches the agent only if the organization's restrictions and the per-tool lists both permit it. Where the organization has allowed or blocked domains for web fetch, the requested URL has to clear the organization's list and the agent's lists, and every URL that a redirect leads to faces the same test. A fetch that any of them excludes comes back as an error result.

An administrator can also switch off web search or web fetch entirely. Calls to the disabled tool then return an error result to the agent, and the session keeps running.